The near-floor re-test rule handles marginal fails in the model × effort cost walk, an eval-driven search for the cheapest Claude model tier and effort level that meets a pre-registered quality floor. Normally a fail moves the walk right, to higher effort on the same tier. If the failing score lies inside the noise bar of the floor, the bar being derived from baseline repeats, the cell is tested again before the walk steps right on its account.